**Building a complete model picker from PHP**

Say an admin screen should offer every available Claude model as an option. The list endpoint in the Claude API PHP SDK hands back results one page at a time, so the code needs the method that continues past the current page. That method is `pagingEachItem()`:

```php
$ids = [];
foreach ($client->models->list()->pagingEachItem() as $model) {
    $ids[] = $model->id;
}
```

If the screen only needs what arrived on the current page, `getItems()` on the same page object is the call to make.